Members of a chess-coaching site go by nicknames and pick a flag from a dropdown that nobody checks. The team plans to register each player with Anthropic and has put a two-week ticket on the board: collect real names and confirm them first, so that the registrations are accepted.

Claude Platform user profiles don't call for that work. A user profile lets Anthropic separate one end customer's Claude API requests from others', and neither creating nor using one requires identifying information. A name and metadata are optional, as is every other field in `POST /v1/user_profiles`. Anthropic also doesn't verify the details that a platform sends.

How much to include is the chess site's decision. It can send its own member reference in `external_user_details.reference_id`, or send `{}` and nothing more. In both cases it receives a `uprof_` ID to send on that player's requests.